While testing a budgeting assistant for freelancers, a developer sees something unexpected. `claude-opus-5-6` wrote a script, the app's sandbox tool ran it, and a web address printed by that script was then fetched, although no user or search had supplied it.

This follows from URL validation in the Claude API's web fetch tool. Results from client-side tools (tools the app executes) count as an allowed URL source by default, even when they echo text Claude produced. A code runner returns whatever the code prints, including any URL Claude put there. The `url_sources` parameter closes that path by excluding the tool:

```json
{
  "type": "web_fetch_20260318",
  "name": "web_fetch",
  "url_sources": {
    "client_tool_results": {
      "type": "except",
      "tools": [{ "type": "tool_reference", "name": "run_code" }]
    }
  }
}
```

`run_code` must match a client tool in the request's `tools` array. Other client tools can echo Claude's text too, for example in error messages.